A paralegal new to a deal team has a stack of supplier contracts that everyone says should go to the review software, and he wonders what to type so that Claude picks up the right workflow.

In the corporate-legal plugin of Anthropic's claude-for-legal repository, that workflow is the ai-tool-handoff skill. Its description says to use it when the user says "send to Luminance", "bulk review" or "AI extraction". There is a second route that needs no phrase from him: the skill also applies when the plugin's diligence-issue-extraction skill hits a high-volume category of documents. In either case, ai-tool-handoff passes the high-volume clause extraction to Luminance, Kira or a similar bulk-review tool and checks the output according to the trust level in the practice's `CLAUDE.md` file.